`aws-external-anthropic:RespondToAccountComplianceReviewCase` covers one route of the Safety Cases API on Claude Platform on AWS:

```text
POST /v1/compliance/review/cases/{id}/respond
```

The Safety Cases API is where a team reviews messages flagged by automated safety monitoring, and a response sent through this route closes the case. As with the rest of the Safety Cases actions, IAM cannot confine the grant to cases from one workspace or one region. It uses `Resource: "*"` and belongs only with principals trusted with all of the organization's cases.